Pay-as-you-go API keys from a Commercial organization are one of two ways Claude Code can fall under zero data retention (ZDR). The keys alone do not provide it. Coverage depends on the organization holding a Legacy ZDR arrangement for the Claude API, under which prompts and responses are not stored at rest after the response returns, apart from legal or misuse-related needs. An exemption still applies: if Claude Code metrics logging is enabled, productivity data like usage statistics may be retained.